**How to Add Context to RAG Chunks with Claude (Python)**

Contextual retrieval asks Claude to describe each chunk of a document before the chunk is indexed for retrieval-augmented generation (RAG). The steps below run once per chunk, ahead of insertion into the retriever database.

1. Take one chunk and the original source document.
2. Send both to Claude with a prompt requesting context.
3. Receive a short snippet that situates the chunk in the document.
4. Join the snippet to the chunk. The result is called a contextualized chunk.
5. Index the contextualized chunk in both the vector index and the BM25 index.

This Python function from Claude Academy's course on Claude with Google Cloud's Vertex AI covers steps 1 to 4:

```python
def add_context(text_chunk, source_text):
    prompt = f"""
Write a short and succinct snippet of text to situate this chunk within the
overall source document for the purposes of improving search retrieval of the chunk.

Here is the original source document:
<document>
{source_text}
</document>

Here is the chunk we want to situate within the whole document:
<chunk>
{text_chunk}
</chunk>

Answer only with the succinct context and nothing else.
"""

    messages = []
    add_user_message(messages, prompt)
    result = chat(messages)

    return text_from_message(result) + "\n" + text_chunk
```

The prompt opens by stating the goal, better search retrieval of the chunk. It then separates its two inputs, with the source text inside `<document>` tags and the chunk inside `<chunk>` tags, and it closes by asking for the succinct context only.

`add_user_message`, `chat` and `text_from_message` are helper functions defined in the course. The whole prompt goes out as one user message. The returned string puts Claude's snippet first, then a newline, then the unchanged chunk, and that combined string replaces the bare chunk in step 5.